**Q: In the Zoom plugin's React chat example, Enter sends but Shift+Enter doesn't, yes? And does it scroll down by itself?**

Yes on both counts. The `Chat` component for the Zoom Video SDK for Web, in the partner-built Zoom plugin of anthropics/knowledge-work-plugins, sends only when Enter is pressed without Shift, and it calls `e.preventDefault()` first. Auto-scrolling comes from a `useEffect` that depends on `messages`. It smoothly scrolls `messagesEndRef`, a ref on an empty `div` after the last message, into view, which brings up the newest message.

```typescript
const handleKeyPress = (e: React.KeyboardEvent) => {
  if (e.key === 'Enter' && !e.shiftKey) {
    e.preventDefault();
    sendMessage();
  }
};

useEffect(() => {
  messagesEndRef.current?.scrollIntoView({ behavior: 'smooth' });
}, [messages]);
```